`.fromEnv()` is available on the `AnthropicOkHttpClient` builder in the Anthropic Java SDK, where it configures the client from system properties or environment variables. Because it sits in a builder chain, manual setters such as `apiKey()` can be called after it. The resulting client combines outside configuration with values given in code:

```java
AnthropicClient client = AnthropicOkHttpClient.builder()
    // Configures using system properties or environment variables
    .fromEnv()
    .apiKey("my-anthropic-api-key")
    .build();
```